Code execution and file creation enables Claude to build a machine learning model from your data. Upload a CSV and ask for a model that predicts a particular outcome. Claude uses Python to train the model on that data, then explains what it did, including the quality of the model and the results. You can have Claude deliver this summary as a report. The feature is available on all Claude plans, with a 30MB maximum per uploaded file.